How well a language model deals with a word that is missing from its vocabulary can depend on a design choice about splitting text. The same choice can influence how large the vocabulary is and how the model performs. It concerns the way a series of characters becomes a series of tokens (words, subwords, characters, or bytes) that a model such as Claude processes, and it is called the tokenization method.